Where to audit Claude Files API requests depends on the platform that carries them. Developers on Claude Models on Google Cloud (Anthropic managed) enable Data Access logs in Cloud Audit Logs, and because Claude Console actions can be absent from those logs, they cover that gap by enabling the Compliance API and reading its Activity Feed. Developers on Claude Platform on AWS enable AWS CloudTrail data events.